Booking a golf lesson usually means weighing several coaches' offerings against one another, checking their open times, and then reserving a slot that works. Those steps — comparing offerings, viewing availability and booking a lesson that fits the user's schedule — are the stated uses of a Claude marketplace app for finding PGA of America Golf Professionals. That app is called PGA – Play Golf.